Will measuring a Claude app mean reorganizing the repository around someone else's evaluation framework? It should not. The existing code is read first, to see how it is structured, and the eval's inputs, runner and grading are then fitted into it. Imposing a framework is explicitly ruled out in the workflow behind `/claude-api build-eval`, the `claude-api` skill's command for building evals of Claude-powered applications.